A conversation in which the executor model consults its advisor model several times can reuse the stable prefix of the advisor's prompt from cache. In the Claude API's beta advisor tool this is opt-in, because a definition with no cache setting leaves that prompt uncached. After opting in, each advisor call writes an entry with the selected lifetime, and subsequent advisor calls in the conversation read the prefix. The field that enables this is `caching`:

```json
{"type": "advisor_20260301", "name": "advisor", "model": "claude-opus-5-5", "caching": {"type": "ephemeral", "ttl": "1h"}}
```